**AgentCoreBackendTestPolicy and the rest of the issue #22 fix**

`AgentCoreBackendTestPolicy` is a set of IAM permissions added to the CDK stack of Anthropic's archived riv2025-long-horizon-coding-agent-demo project, scoped to canopy-* resources. It was part of the issue #22 backend verification fix. The same fix put AWS data-plane commands on the agent's security allowlist: DynamoDB scan/query, CloudWatch logs and Lambda invoke. Prompts were updated with examples of backend-verify.cjs, the script that verifies tests by running shell commands, for all categories. The initial and continuation messages in `claude_code.py` received category-specific verification guidance. The README advises reviewing the IAM policies and allowlist before deploying to accounts with real workloads or data.